Mei's legal team already has a privacy plugin configured, and she is now setting up AI governance. She notices that the questions about assessing new tools feel familiar and wonders whether the two practices overlap. The cold-start-interview skill of the ai-governance-legal plugin, in Anthropic's claude-for-legal repository, addresses this near the end of setup. If the company has a privacy plugin configured, Claude notes: "Some of this overlaps with your privacy practice — PIAs and AI impact assessments often cover the same ground. Once both plugins are calibrated, I can flag when a use case needs both."

PIAs are the assessments on the privacy side. Two conditions apply: the note is given when a privacy plugin is configured, as Mei's is, and the flagging of use cases that need both assessments comes once both plugins are calibrated.